`modelPricing` is a Claude Code setting that reports spend at an organization's contracted rates instead of list price. Its scope is managed only, which means it works in the managed settings that the organization deploys. It does not work from the user file `~/.claude/settings.json`, the project file `.claude/settings.json`, or the local file `.claude/settings.local.json`.